Node.js 22 or later is the runtime requirement for the TypeScript SDK worker that serves self-hosted sandboxes in Claude Managed Agents (beta). That worker also expects to find the `unzip` and `tar` binaries on the `PATH`. The Python and Go SDK workers differ: both handle archive extraction with their standard libraries and call for no additional binaries. All three still share the base requirement of a Linux or macOS host with `/bin/bash` at that exact path.